A developer who wants a worked Python example of Claude answering from retrieved knowledge through a LangChain agent needs three pieces: a language model, a way to turn text into embeddings (vector representations), and a way to retrieve matching knowledge. One published combination fills those roles with Claude, Voyage AI and Pinecone respectively, tied together by LangChain v1. James Briggs walks through it in the Claude Cookbook under the title "Claude RAG agents with LangChain v1", dated March 14, 2024.